One number in the grid catches Kenji's eye. He teaches high school, uploaded a class survey CSV in the Claude app, and asked for a clickable correlation matrix, which has a cell for every pair of variables. The cell for sleep and GPA looks interesting. He wants to see the individual points behind it without losing his view of the other pairs.

He only needs to click the cell. Claude opens a scatter plot for that pair of variables below the matrix. The grid stays in place while the detail expands beneath it, so the overview remains available, and any cell works the same way.

From the scatter, Kenji can go further by asking Claude to split it by a third variable to see whether the relationship holds. This works on web or desktop at claude.ai.